An elevator-maintenance company wants every fault-code lookup by its Claude-based assistant written to the company's own log in a custom format. Its Java developer plans to control each step and asks what processing a call from Claude involves.

Custom logging is one of the cases suited to the manual loop, alongside human-in-the-loop approval and conditional execution. In that loop, handling a tool call has three parts:

1. Parse the `tool_use` blocks, which carry Claude's calls to tools.
2. Format `tool_result` responses, which carry each tool's outcome back to Claude.
3. Handle errors with `is_error`, for example when the fault-code database fails to answer.

The developer adds log lines around these steps. A project without such needs can use the SDK's tool runner, in beta on every model and available in Java, which handles the agentic loop and error wrapping automatically.